Enter is the send key when `ant beta:sessions connect` (`ant` CLI 1.32.0 or later) has your terminal attached to a Claude Managed Agents session. Whatever you typed on the input line goes to the session as a `user.message` event. To add a line break without sending, use Alt+Enter or Ctrl+J. One exception applies: the view is read-only for a session that is `terminated` or has been deleted.